Two jobs come up when HubSpot contacts are read in Anthropic's Small Business plugin: resolving an ambiguous match and connecting a contact to other records. For the first, the user is shown the contact's `firstname`, `lastname` and `company`. For the second, associations with deals and activities are made by way of `hs_object_id`. Both practices are set out in `hubspot-fields.md`, the field reference for the `crm-autopilot` skill.